A course administrator at a fitness-certification business needs to see who has signed up for a set of recorded classes and to sign up new students from the company's own system. Both jobs use the `registrations` path of a Video On-Demand (VOD) channel in the Zoom Events API. The Events reference in the Zoom plugin, a partner-built Claude plugin in Anthropic's knowledge-work-plugins repository, shows them this way:

```
GET  /zoom_events/hubs/{hubId}/vod_channels/{channelId}/registrations   ListVODRegistration
POST /zoom_events/hubs/{hubId}/vod_channels/{channelId}/registrations   VODTicketRegistration
```

GET lists the registrations, and POST makes a VOD channel registration. Although the second operation ID contains the word "Ticket", its path runs through the hub and channel, separate from the event ticket endpoints. Requests go to `https://api.zoom.us/v2` plus the path.